**I have a URL and I want Claude to give me the gist of that page. What's the basic approach?**

The Claude Cookbook recipe "Summarizing web page content with Claude Haiku", published March 13, 2024, does this in three steps:

1. Fetch the page in your own code. The recipe uses Python's `requests` library and a Wikipedia article as its example.
2. Put the page content into a prompt, together with an instruction asking for a summary.
3. Send that prompt to Claude Haiku through the Claude API and print the reply.

Your program does the downloading, so what Claude Haiku (`claude-haiku-5-5`) receives is the content of the page and not the URL. The recipe calls the model with the Anthropic Python library's `client.messages.create`.